**Microsoft Edge policies and `claude://` links**

`URLBlocklist` and `AutoLaunchProtocolsFromOrigins` are Microsoft Edge policies that affect sign-in to a plugin's remote MCP server in Claude Desktop on 3P (third-party), which depends on a `claude://` link reaching the app. A `URLBlocklist` entry such as `claude://*` blocks that link. An `AutoLaunchProtocolsFromOrigins` entry with the protocol `claude` and the authorization server's origin opens the link without asking the user.